**Pre-built vs. custom Agent Skills: which products have which?**

The Claude API and claude.ai have both kinds, while Claude Code has a gap. Pre-built Agent Skills are the ones Anthropic provides for document work: PowerPoint, Excel, Word and PDF. Custom Skills are the ones you write yourself, each with a `SKILL.md` file.

| Product | Pre-built document Skills | Custom Skills |
| --- | --- | --- |
| Claude API | Yes | Yes |
| claude.ai | Yes | Yes |
| Claude Code | No | Yes |

If you need Anthropic's ready-made Word Skill, for example, use it through the Claude API or claude.ai. Claude Code accepts Skills that you author, but none of the four pre-built document Skills is available there.